**Q: We track all our model calls with OpenTelemetry tracing for the Claude API. I figured that would also capture sessions on our self-hosted runners, but some calls seem to be absent. Bug?**

It's a known limit if those runners use the self-hosted Agent Proxy. OpenTelemetry tracing for the Claude API can miss model calls from sessions behind that proxy, which is in public beta and runs in your own network between Claude Code sessions and the services they call. Use Claude Code monitoring for these sessions instead. When you set it up, avoid the `grpc` telemetry export, which fails through the proxy: set `OTEL_EXPORTER_OTLP_PROTOCOL` to `http/protobuf`, set `OTEL_EXPORTER_OTLP_ENDPOINT` to your collector's HTTP endpoint, and allow `POST` to its host and port in a Claude Tag bundle that applies to the sessions.